When Claude API requests look the same but fail to reuse cached content, check for a detail that alters the prompt's bytes. A timestamp may have been inserted, JSON keys may have been reordered, or one tool in the list may differ from the previous request. Any one of these modifies the rendered prefix, and prompt caching, which matches prefixes on exact bytes, no longer matches from that position onward.